Mid-conversation tool changes let a Claude application alter its tools once a conversation is under way. On Amazon Bedrock, where Claude Fable 5.2 and Claude Mythos 5.2 are served only through `bedrock-runtime`, Anthropic's docs list neither model for this feature. Tool use itself is GA on Bedrock as a platform, but code for these two models there should not depend on changing tools in the middle of a conversation.